During code review, Priya notices that her teammate's callback handler trades the sign-in code for a token as soon as the browser returns, and only afterwards looks at who sent the response. The handler belongs to a Model Context Protocol (MCP) client that reaches protected servers over HTTP.

The order is wrong under the MCP authorization specification (version 2026-07-28). On receiving an authorization response, an MCP client MUST apply the `iss` validation of RFC 9207 Section 2.4 before transmitting the authorization code to any token endpoint. The `iss` parameter names the issuer of the response, and the client checks it against the `issuer` it recorded from the authorization server's validated metadata before the redirect.

Priya asks for this sequence: receive the callback, validate `iss`, and only then send the token request with the `code_verifier` and `resource`.